**Ending a member's Claude sessions while keeping their membership**

An organization may want a member signed out of Claude everywhere without taking them off the member list. The Claude API beta has a call for this. It ends the person's sign-in sessions and clears their trusted devices in every place they use Claude, so other organizations and individual plans are affected too. Membership in the organization is not removed. The operation is Sign Out User:

```
POST /v1/organizations/users/{user_id}/sign_out
```